# Decision guide: by reference or by value for a mid-conversation tool

A Claude API conversation can gain a tool after its first request in two ways, both through an appended `role: "system"` message with a `tool_addition` block. *By reference* points to a tool declared in `tools`. *By value* carries the whole definition in the message and needs the beta `inline-tools-2026-09-15`.

| Situation | Choice |
|---|---|
| The tool is known at the first request but should appear later | Declare it in `tools` with `defer_loading: true`, then show it by reference |
| The tool is new since the first request | Define it by value |
| The new tool should also be deferred | Define it by value with `defer_loading: true` inside `definition` |
| The tool is computer use or browser use | Declare it in `tools` and add it by reference, since the beta does not allow defining these in a message |
| The tools come from an MCP connector server | Also send the beta `mcp-client-2026-09-15`, make the `definition` an `mcp_toolset`, and leave connection details in `mcp_servers` |

**Mixing the two styles takes one header.** `inline-tools-2026-09-15` handles changes by reference as well, so `mid-conversation-tool-changes-2026-07-01` can be left off. Placement works identically either way. In particular, neither kind of change may sit directly after a paused assistant turn.

**Deferring everything has a price.** Leave at least one entry in `tools` non-deferred, and note that a tool search tool satisfies this. An all-deferred array returns a 400 unless the request has the `inline-tools-2026-09-15` header and a `tool_addition` block in `messages`. Even when it passes that way, the first by-value definition brings one full cache miss.